Putting Claude Workload Identity Federation configuration under infrastructure as code takes one manual step per organization. Giving a workload organization-admin access is a deliberate human action, so a pipeline cannot grant it to itself. Once a person has done it in the Claude Console, that single trusted workload uses the Admin API to handle federation issuers and all workspace-scoped federation rules. The object created by hand is a federation rule set to `oauth_scope: org:admin`, aimed at a service account with an `organization_role` of `admin`.